Prompt caching in the Claude API speeds up input processing, but a fully cached request can still take longer overall than the request that wrote the cache if its answer is longer. The Claude Cookbook's multi-turn example (August 14, 2024, `claude-sonnet-4-5`) recorded this. Turn 1 read nothing from the cache, produced 22 output tokens and took 5.79 seconds. Cached turn 2 produced 247 tokens in 8.29 seconds, turn 3 produced 293 in 10.14 seconds, and turn 4 produced 300 in 9.53 seconds.